**Can customer-owned storage be undone?**

Only partly. With Enterprise Frontier Safeguards (EFS, beta) on Claude Platform on AWS, customer-owned storage is a bucket that you supply. You may change the bucket or stop using it, but stopping takes the workspace off EFS. Adopting this storage can also permanently turn on Access Transparency, the record of Anthropic personnel access to covered data. Plan for the bucket to serve one Anthropic organization only.